# How to plan and build a multi-tool reminder feature with the Claude API

These steps follow the approach of the reminder project in Claude Academy's "Building with the Claude API" course. A custom tool is a capability that you build and offer to Claude, and tool calling is Claude's use of it while handling a request.

1. **Write down a request to support.** The course uses a reminder for a doctor's appointment "a week from Thursday."

2. **Estimate the number of tools.** A goal of this kind takes 3 to 4 custom tools. The course's project settles on three.

3. **Give each limitation its own tool.** Keep the tools separate, with one challenge apiece:
   - Get the current date time
   - Add duration to date time
   - Set a reminder

4. **Start with the simplest tool.** Implement it before touching the others. The purpose of starting small is to understand how tool calling works before you build more complex functionality.

5. **Add the remaining tools one at a time.** The course builds them in sequence and does not introduce all three at once.

6. **Try a natural language request.** With all three tools in place, send something like "remind me in a week." Claude should be able to combine the tools, working out the exact time and then setting the reminder.

Step 6 depends on the full set. The date tools establish when the reminder belongs, and the reminder tool creates it, so the end-to-end request becomes possible only after the last tool is built.